Credentials stored in a vault on Claude Platform on AWS borrow their AWS IAM permissions from the vault; no credential-specific action exists. A script that adds a credential, changes it, archives it or deletes it needs `aws-external-anthropic:UpdateVault`. If the script also lists credentials (`GET /v1/vaults/{id}/credentials`) or fetches one (`GET /v1/vaults/{id}/credentials/{id}`), it needs `aws-external-anthropic:GetVault`. Those reads come back without the secret fields, because the secrets are write-only.